**Q: New staff always bring odd policy questions in their first weeks. Does the Claude Academy nonprofit hiring tutorial show Claude handling one, and where does the answer come from?**

It does, and the answer comes from the handbook. In "Hire and onboard a new team member with Claude," which uses Claude Cowork, the newly hired development associate asks whether she can keep a gift card from a donor. Claude replies based on what the handbook says. In that tutorial, Claude has already built the hiring packet and planned the associate's first 90 days, so the gift card question shows Claude helping with a policy matter after the new team member has joined.